Priya maintains a small search tool for an architecture firm, and every night her script downloads the full list of files in Google Drive to work out which drawings were edited. She wants to fetch only what is different since the last run.

The Google Drive API v3 endpoint reference in the google-drive plugin of the anthropics/claude-tag-plugins repository points her to the changes feed. It describes the feed as a cursor-based log of every modification visible to the user and calls it "the right way to sync incrementally instead of re-listing." A cursor is a token that marks a position in that log. Priya gets a first cursor from `GET /changes/startPageToken`, passes it to `GET /changes` as `pageToken`, and stores the `newStartPageToken` she receives once she has caught up, ready for the next night.